**Q: How does a team get started with self-hosted Claude Managed Agents? Is there a signup form, or does any Claude Console account work?**

Access is requested through your Anthropic account team, so contact them if your organization doesn't have it yet.

Check one thing before you do: you may already belong to a Claude Console organization that has access. In that case, sign in to the Claude Console at https://platform.claude.com and switch to that organization. Signing in isn't the whole job if you're a member of several organizations, because you need to be in the one that has access. If you had the documentation page for the feature open, reload it after switching.